Deciding which inputs are mandatory is part of designing a Claude API tool. A file-writing tool cannot act without knowing the path and the contents, so both are mandatory. A weather tool depends on the location, whereas its temperature unit can be left optional with a default. Only parameters of the indispensable kind go into the `required` list of `input_schema`, which for the file-writing tool reads:

```json
"required": ["path", "contents"]
```